Seeing a delete marker above an older version under `slab/` or `media/` is normal in a versioned, customer-owned Amazon S3 bucket for the Enterprise Frontier Safeguards (EFS) beta on Claude Platform. The older version survives for at least 3 days until the lifecycle rules permanently delete it, and the marker is cleared after that. The marker comes from a delete that Anthropic made through its maintenance role.